**Threat model: who chooses the user profile on a Claude API request**

**Asset.** The link between a request and an end customer. The Claude API makes that link from the `anthropic-user-profile-id` header, whose value is the `uprof_` ID that Anthropic issued for the customer's user profile. Your internal customer identifier does not belong in it. Because a restriction or ban can apply to a single profile, the header has to be present and correct on all requests made for that customer.

**Risk 1: impersonation.** If your service forwards an ID supplied by the customer's client, one customer can send requests under another customer's profile. *Control:* authenticate the customer, then read the ID from your own record of them.

**Risk 2: inconsistent call sites.** IDs set in many handlers are easy to miss. *Control:* set the ID in one shared place, for example the gateway or the API client wrapper.

**Risk 3: a changing ID.** A `passthrough` profile belongs to a company that buys API access from you. When a conversation switches to such an ID or away from one, it can lose its earlier thinking blocks. *Control:* keep the same `passthrough` ID on every request in the conversation. Conversations already in progress when you first start sending the ID can be affected, and you should send it anyway.

**Risk 4: no view of individuals.** A company's profile stands for the whole company. *Optional control:* when a request comes from one person you can identify, put an identifier for them in `metadata.user_id` on the Messages request. That is the request's own `metadata` object, not the `metadata` field of the profile.